**Two views of one session: the stream and `sessions.retrieve()` in Claude Managed Agents**

A client can observe a Claude Managed Agents session in two ways. The SSE event stream pushes events as they happen, and `sessions.retrieve()` returns the session's queryable state on request. Each answers a different question, and they are not perfectly synchronized.

The stream decides when to stop reading. A consumer passes each event to its handler first, then leaves on `session.status_terminated` or on a `session.status_idle` event whose `stop_reason.type` is anything other than `requires_action`; for `requires_action` it continues.

Retrieval takes over after the exit in two situations. The first is diagnosis. An `end_turn` stop reason reports normal completion, but `retries_exhausted` reports a terminal failure, and its error state is found by retrieving the session.

The second is cleanup that a user has requested. The idle event runs slightly ahead of the queryable status, so calling `sessions.archive()` or `sessions.delete()` straight after the break sometimes produces a 400 with the message "cannot delete/archive while running." Polling closes the gap, as in this TypeScript code for the beta sessions API:

```ts
let s
for (let i = 0; i < 10; i++) {
  s = await client.beta.sessions.retrieve(session.id)
  if (s.status !== 'running') break
  await new Promise(r => setTimeout(r, 200))
}
if (s?.status !== 'running') {
  await client.beta.sessions.archive(session.id)
}
```

If ten reads at 200 ms intervals all report `running`, the guard skips the archive, and the client lets the session settle or escalates. The poll does not cover open workflow runs: with one open, the call might still return a 400 on an `idle` session, and a successful archive ends the run.